Priya is building her first app that talks to Zoom, and she needs to know which permissions go with which API calls before she writes any authorization code. The Zoom plugin in Anthropic's knowledge-work-plugins GitHub repository, at `partner-built/zoom-plugin`, includes a reference file for this: `skills/oauth/references/classic-scopes.md`.

The file lists Zoom's classic OAuth scopes, the named permissions that an app is granted. They are grouped by category, such as Survey Management, TSP, Tasks and User. Each entry gives the scope name, a short description and its associated APIs. For example, `tasks:delete` is described as "Delete user's task(s)" and lists the "Delete a task" API. Priya can find the call she needs and read off the scopes that list it. The file cites https://developers.zoom.us/docs/integrations/oauth-scopes/ as the origin of its content.